**Q: Every early startup I've worked at carried tech debt and cleaned it up later. Surely debt from AI-written code works the same way?**

Anthropic's Founder's Playbook for AI-native startups says it doesn't. The guide accepts that some technical debt is appropriate at the MVP (minimum viable product) stage, provided it is managed before scaling. That ordinary kind builds gradually and can be cleared over time or in a dedicated sprint. AI technical debt, by contrast, compounds. When specs and architectural constraints aren't written somewhere the AI can read them, each session re-derives foundational decisions from scratch, and those decisions drift. The result is a codebase with no coherent mental model behind it, because the pieces were never designed to fit together. The guide notes that this problem tends to surface late.